**`npx` for TypeScript MCP reference servers**

`npx` runs TypeScript-based Model Context Protocol (MCP) reference servers directly. The package name carries an exact version after `@`. This command starts the Memory server at version 2.2.2:

```bash
npx -y @modelcontextprotocol/server-memory@2.2.2
```

Always give an exact version, check the package's npm page for the current one, and update the pin when a security fix is released. The pin does not cover the package's dependencies.